**Q: Checking before I negotiate: a cost buildup from the Claude for Manufacturing plugin's quote-build skill shows our margin separately, not mixed into material, right?**

A: Right. The quote-build skill applies margin on top, per the configured rules, and always shows it as its own line in the buildup. Its instruction is "Never bury margin inside another line." The reason fits your situation: an estimator negotiating with a customer needs to know exactly how much room they have. A margin folded into the material line would be invisible both to the estimator and to their manager.